Breakpoint target selection in Claude's automatic prompt caching, the mode enabled by a top-level `cache_control` field in the Messages API, starts at the last block of the request. When that block is not eligible to hold the automatic cache breakpoint, the system walks backward until it reaches the nearest eligible block. The walk is silent, with no warning. Should no block qualify, caching is skipped for the request.